**Seeing and controlling dropped thinking blocks**

On Claude Fable 5.1, a replayed thinking block fails a check when something ahead of it (`system`, `tools`, or an earlier message) has been changed. A developer may want to decide whether such a block is rejected or dropped, and the setting for that is `prefix_mismatch_behavior`. The developer may also want to know which blocks the API dropped, and the `input_transformations` response field lists them. Both are in beta and become available when the request sends the header `thinking-binding-controls-2026-08-01`.